`[<block type> content not shown]` is the placeholder pattern for binary or structured content in Claude Compliance API local session transcripts, which cover sessions on users' machines in Claude Enterprise organizations. Images, PDFs and other binary or structured blocks are not returned. Each one becomes a `text` block carrying the placeholder, with `truncated` set to `true`. An image appears as follows:

```json
{
  "type": "text",
  "text": "[image content not shown]",
  "truncated": true
}
```